`managed-agents-2026-04-01` is the beta header for Claude Managed Agents, a feature in beta status. Within it, the Claude API restricts certain calls made by code in cloud sandboxes with `limited` networking. A restricted call can fail with 400 or 403 even though its API key is valid, so the message text is what to compare against the known sandbox-restriction errors. When it matches one, move the call out of the sandbox.